Listing, searching or writing Resources in the Model Context Protocol (MCP), and similar operations that go further than one read, are being prototyped in the repository `experimental-ext-filesystems`. A separate need, transferring a file out of band between a client and a tool, belongs to `experimental-ext-file-uploads`. Someone deciding where to look should match the task to the repository: Resource operations to the first and client-to-tool file movement to the second. Each is an Experimental MCP extension and can change at any time without notice.